When a Canva design has comment threads that suggest changes, those suggestions can be applied automatically on request. The user asks in plain language for the threads to be read and the suggested changes to be made to the design. This capability comes from the Canva plugin listed in the Claude plugin marketplace, which requires a connection to the Canva MCP server.